**Q: We've had our custom slash commands in `.claude/commands/` for a long time. Someone said that folder is dead now. Is it? And where should new ones go?**

It isn't dead. Claude Code continues to support `.claude/commands/`, though it's the legacy path. Skills are the recommended form, so use those for anything new. A skill is defined by a `SKILL.md` file under `.claude/skills/`; a `/ship` command, for instance, lives in `.claude/skills/ship/`. Claude Code will write one if you ask with this pattern:

```
make me a /[name] skill that [steps]
```

The new command works immediately without a restart, and it's shared with anyone who clones the repository.